**Checking mechanical requirements in an Agent Skill's output**

Whether a file is valid JSON, has the correct row count, or exists with the expected dimensions is a mechanical question that code can answer. When an Agent Skill eval contains assertions of that kind, handing them to an LLM along with the outputs is the simplest route, but LLM judgment is less reliable for such checks. The tool to use is a verification script, which also carries over from one eval iteration to the next.